**Verify role error, but my role names aren't fixed. What should I check first?**

***Test setup** for our Enterprise Frontier Safeguards S3 bucket reports "Anthropic could not assume the verify role".*

When roles lack fixed names (like `anthropic-efs-ingest`), or the bucket passed earlier, first confirm that your AWS setup finished using the **Connect storage** dialog's file or values. Also compare the AWS account ID and region you entered with where you deployed. Correcting either means deleting the storage destination and connecting a new one.

A setup file copied from elsewhere can produce role names the test can't locate. If you used one, delete the destination, connect a new one under a new bucket name, and use the dialog's file. Enterprise Frontier Safeguards (EFS) is in beta.